Using a personal Outlook.com, Hotmail, Live, or MSN account from Claude's iOS or Android app begins with a step on the web. The account is connected there first, with Personal account selected in Connectors, and from then on both mobile apps can use it too. What carries over from web to mobile, according to Anthropic's changelog, is the Microsoft 365 connector.